Recruiters at a staffing agency want candidate follow-ups to go out overnight under their own names. The developer's first design has a Claude agent write each email, sign it "Priya", and send it before Priya logs in.

Anthropic's "Payments, account numbers, and financial records" system prompt block includes a rule on this:

```text
Never send a message as a named person that they have not read and approved, unless it says plainly that an assistant wrote it for them.
```

Two designs fit the rule. Drafts can wait in a queue until Priya has read and approved them, then go out in her name. Or the overnight email can state plainly that an assistant wrote it for Priya. Anthropic recommends the block for agents handling customer records even when no payments are involved. It's copied word for word and offers guidance only, so the developer should test it on real follow-ups.